`{"type": "null"}` has to be permitted by the schema itself when data might be missing and you use structured outputs or strict tool use on Claude Sonnet 5.6. One way is a branch in `anyOf`:

```json
{ "anyOf": [{ "type": "string" }, { "type": "null" }] }
```

Telling the model in the prompt to return `null` isn't enough. When the schema requires a value that the input text doesn't contain, Claude Sonnet 5.6 can make one up or fail to match the schema.